**I'm writing the on-call runbook for our Claude Managed Agents (beta) self-hosted workers. Is there one place to look whenever a memory store misbehaves?**

No, the runbook needs three entries, because each kind of failure surfaces somewhere different.

- **Mount failure:** the worker can't mount the store when it claims the session. It writes the problem to its log and fails the work item.
- **Sync failure:** the worker writes it to its log and stops there. The session is never told.
- **Refused write to a read-only store:** the agent receives a tool error.

For the first two, send the on-call engineer to the worker's log. Only the third kind reaches the agent itself.